Red text scrolled past during maintenance at a translation agency, yet Claude still answers questions from the glossary server. The engineer is tempted to close the ticket, since everything appears healthy.

Working traffic proves little here. When setup fails during a certificate authority (CA) replacement on a Claude Enterprise MCP tunnel, the proxy goes on serving its current certificate until that certificate expires. The daily renewal stays silent about the problem until 30 days before that date. Meanwhile, with the stored setup-created CA deleted, nothing can renew the server certificate until setup passes.

The engineer should correct the setup error and run setup again before moving to any later step. On Docker Compose, a passing run's log ends with `init completed successfully`. On Helm, the rerun is `helm upgrade` at the recorded chart version and digest, or a manual sync with Argo CD.